Writing ad copy, coming up with creative concepts, analyzing creative fatigue and proposing tests based on brand and performance evidence are grouped into a single skill in Adspirer's plugin for Claude, Adspirer Social Ads. The skill covers both new writing and refreshes of creative on Meta and TikTok, and its name is `adspirer-social-ad-creative`.